**Why a native module isn't compiled in a Claude Code plugin**

A dependency that builds its native module in a `preinstall`, `install`, or `postinstall` script ends up downloaded but uncompiled after Claude Code's automatic plugin dependency install. Claude Code doesn't let code from the plugin or its packages execute at that stage. The earlier step of fetching an npm-source plugin also runs none of that package's install scripts. During the dependency install, the flag that suppresses lifecycle scripts is `--ignore-scripts`.